**Q: Building an eDiscovery export of cloud sessions. I tried my `sk-ant-admin01-...` key on the Claude Compliance API and got a 403. Isn't an admin key the most powerful one?**

An Admin API key can't call the remote (cloud) session endpoints at all, so 403 Forbidden is the expected response. Use a Compliance Access Key with the `read:compliance_user_data` scope, sent in the `x-api-key` header. The export takes two steps: `GET /v1/compliance/apps/sessions/remote` lists session metadata, and the messages endpoint returns one session's transcript.

```bash
curl --fail-with-body -sS \
  "https://api.anthropic.com/v1/compliance/apps/sessions/remote/cse_01WpQrStUvXyZaBcDeFgHjK6/messages" \
  -H "x-api-key: $ANTHROPIC_COMPLIANCE_ACCESS_KEY" \
  -H "anthropic-version: 2026-10-21"
```

Both endpoints are read-only and support eDiscovery exports and data loss prevention (DLP) enforcement. They are limited to Claude Enterprise organizations, and coverage of some products is in beta.